Before relying on Claude Desktop's MCP servers in an SSH session, install their commands on the remote machine that runs Claude Code, since that machine is where most of the servers start. Check the server arguments and any environment variables prefixed `MCP_` for secrets too, because Desktop transmits them to the remote machine, and they should hold secrets only if you trust it with them. The servers in question are the ones configured in `claude_desktop_config.json`.